The Owner of a Claude organization at a logistics firm wants every field sales rep to have the company's Salesforce tooling in Claude, while the marketing group should be free to add it if they like. He is looking for a way to treat the two groups differently.

Salesforce in Claude, the plugin that brings Salesforce data and workflows into Claude, is distributed by installation preference. After the Salesforce admin has requested access and completed Salesforce's setup instructions, a Primary Owner or Owner finds Salesforce Marketplace and chooses a preference for the groups that should use the plugin. The three choices are installed by default, available for install, and required. He could pick required for field sales and available for install for marketing. The plugin is in beta on all paid plans for organizations Salesforce approves.